Interview practice is the whole point of the app that Adaeze, a career coach, commissioned on the Claude API. During testing, the assistant drifts. It asks one interview question, then wanders into general chat and no longer sounds like someone across the hiring table.

Giving Claude a role through a system prompt addresses this. A system prompt is a plain string of guidance, sent in the `system` parameter of `client.messages.create`, that tells Claude how to respond. It does two things that matter here. When it names a role, Claude tries to respond the same way a person in that role would. It also helps keep Claude on task.

Her developer adds this in Python:

```python
client.messages.create(
    model=model,
    messages=messages,
    max_tokens=1000,
    system="You are a job interviewer. Ask the candidate one question at a time."
)
```